A programming-course autograder assumes every tool request from Claude is a shell command and answers each one in its own message. Adding a second tool, for filing a report, breaks that design.

The subagent loop in Anthropic's orchestration mode example (Claude API, Python SDK, `claude-opus-5-6`) routes each `tool_use` block by `block.name`:

```python
match block.name:
    case "report_findings":
        report = json.dumps(block.input, indent=2)
        output, is_error = "Findings recorded.", False
    case "bash":
        output, is_error = handle_bash_block(block)
    case _:
        output, is_error = f"unknown tool: {block.name}", True
tool_results.append({"type": "tool_result", "tool_use_id": block.id,
                     "content": output, "is_error": is_error})
```

`handle_bash_block` runs the command locally, unsandboxed. An unrecognized name becomes an error result. After all blocks are handled, a filed report is returned immediately. Otherwise the results travel together in one user message: `messages.append({"role": "user", "content": tool_results})`.